Claude has just turned Ahmed's old team project into a reusable set of instructions for writing facility maintenance reports. His crew is waiting, and he is tempted to send the file right away without opening it.

What he has is a skill, which teaches Claude one task, and in Claude Desktop connected to Claude for Government its creator reads it before sharing it. Ahmed opens **Plugins** in the sidebar, then **Skills**, and opens the skill. He reviews its description and all of its instructions.

There are three things to check as he reads. The steps should match how his team actually works. The skill should hold no passwords or private details. His agency's policies should allow sharing it. After the review, he tries the skill with a test request and then shares it.